A check against a customer ledger, and usage records kept by the benchmark runs, stand behind the dollar amounts in one group of Anthropic's coding measurements for Claude models. For every request, whatever prompt came before is priced as a read from the prompt cache, while newly added tokens are priced as a write with a 5-minute duration. This mirrors how a customer's organization is metered, and it is the pricing method for Anthropic's SWE-bench Pro subset.